**I tested with `ant beta:organization:users list --limit 10`, got ten members, and then rewrote it in Python with the same number. Will the script behave the same way?**

It won't, because the same word means different things in the two tools. On that `ant` CLI command, `--limit 10` caps the results. In Anthropic's Python SDK, `limit=10` on the Admin API's member list is the page size: members arrive in pages of ten, and the iterator keeps fetching pages until the list is exhausted. A plain loop therefore visits everyone in the organization.

To match the CLI's ten, end the loop yourself:

```python
for count, user in enumerate(client.beta.organization.users.list(limit=10), start=1):
    print(f"{user.id}: {user.email} ({user.role})")
    if count == 10:
        break
```

Remove the counter and the `break` when you want the full membership.